**My team lives in Slack all day and people groan whenever I bring in another piece of software. If we pick up Chaser, I assume everyone has to sign into a separate dashboard and sit through onboarding, right?**

Not according to Chaser's listing in the Claude marketplace. The listing says a team using Chaser creates, assigns and tracks tasks right inside Slack conversations instead of switching to a separate tool, and it describes this as "no new app to learn and no training required." That last part is the listing's own claim about Chaser, a Slack-native task and project management app. Going by that description, the work of making a task, handing it to someone and following its progress stays in the Slack conversations your team already uses.